**`claude auth logout` before a Claude for Government sign-in**

`claude auth logout`, run in a terminal, signs a user out of Claude Code. VS Code's **Claude Code: Logout** command serves the same purpose. Users should run one of them to remove any earlier claude.ai sign-in before their first sign-in through the Claude for Government gateway, where Claude Code is in early access. Signing out at a later point also removes the gateway sign-in.

```bash
claude auth logout
```